Cardiac rehab patients dictate their exercise sessions into a HIPAA-governed app, and Claude files each one through a function. The developer has to decide which part of the request should carry a patient's name and heart rate.

With strict tool use (`strict: true`, which makes tool inputs follow the JSON Schema), protected health information (PHI) belongs only in message content, meaning prompts and responses. HIPAA safeguards protect that content. The compiled tool schema sits in a separate cache that does not get the same PHI protections, so it should describe field shapes only. In the Python SDK with `claude-opus-5-6`:

```python
client = anthropic.Anthropic()

response = client.messages.create(
    model="claude-opus-5-6",
    max_tokens=1024,
    messages=[{"role": "user", "content": "Log for Sam Doe: treadmill, peak heart rate 118"}],
    tools=[
        {
            "name": "log_session",
            "strict": True,
            "input_schema": {
                "type": "object",
                "properties": {
                    "patient": {"type": "string"},
                    "peak_heart_rate": {"type": "integer"},
                },
                "required": ["patient", "peak_heart_rate"],
                "additionalProperties": False,
            },
        }
    ],
)
```